A systems administrator at a video effects studio hands each new hire a text file of remote build machines to connect to. She would rather manage remote connections centrally in Claude Desktop on 3P (third-party).

SSH is managed with Capabilities keys. Six also work with Admin Console deployments:

- `sshHostAllowlist`: SSH host allowlist
- `sshConfigs`: SSH connections
- `sshClientPath`: SSH client program
- `sshTransport`: SSH connection engine
- `sshHostSandboxUnavailable`: When the sandbox cannot start on an SSH host
- `remoteFileDownloads`: SSH and WSL file downloads

A seventh, `sshHostProgramsPreinstalled` (Use preinstalled programs on SSH hosts), has no Admin Console badge. Her text file maps most closely to `sshConfigs` and `sshHostAllowlist`. Unless labeled otherwise, each key can go in an MDM profile or the local configuration file, or come from a bootstrap server.